**Choosing a deployment for a railway-manual generator**

A railway supplier produces very long maintenance manuals and wants cut-off turns to be continuable. Its existing code calls Claude through Converse on Amazon Bedrock (bedrock-runtime), and the team is weighing other platforms.

The feature needed is Resumable Messages (beta header `resumption-2026-10-08`), which continues a paused turn from a token. On bedrock-runtime it works through InvokeModel only, so the Converse code would have to change. Neither Amazon Bedrock nor bedrock-runtime offers it in AWS GovCloud.

It is in beta on both of those platforms and on these others:

- Claude API
- Claude Platform on AWS
- Claude Models on Google Cloud (Anthropic managed)
- Claude Models on Google Cloud (Google managed)
- Microsoft Foundry